**Besides credentials, are there env vars I should audit before shipping the Anthropic Go SDK v2 to production?**

Check two: `ANTHROPIC_CUSTOM_HEADERS` and `ANTHROPIC_WEBHOOK_SIGNING_KEY`. In Go SDK v1 they were read only when neither the environment nor a profile on disk held a credential, so on a host with `ANTHROPIC_API_KEY` set, they had no effect. In v2 (API version `2026-10-21`), they apply to every client that `anthropic.NewClient` builds. A value that someone left on such a server will take effect after the upgrade, so confirm that each one is still what you want, and unset it if not.